**No total and no conversion across mixed units**

"A total computed across two units is not a total." Even a hedged figure like "about 6,200 each if box12 means twelve" is ruled out, because the contents of a `box12` must come from the plant rather than be inferred. When one key shows quantities in conflicting units (each and box of twelve, or inches and millimetres), each quantity is reported separately in its unit, no combined sum is given, and the row gets an integrity flag that the report names. These instructions to Claude are in `data-consolidate`, a Claude for Manufacturing plugin skill.